**Q: Tested SDK versions for receiving file uploads from Claude over MCP?**

Anthropic ran its upload samples for the experimental MCP File Uploads and Downloads extension (`io.modelcontextprotocol/files`) on these versions:

- **TypeScript**: `@modelcontextprotocol/server` 2.4.0, served with `createMcpHandler`
- **Python**: `mcp` 2.3.0

Both samples use the SDK's low-level `Server` class. Note the TypeScript package name. It is `@modelcontextprotocol/server`, not `@modelcontextprotocol/sdk`, and version 1.32.2 of the latter, which the MCP server quickstart for Claude uses, can handle neither uploads nor downloads. Whatever library you choose has to support MCP revision 2026-07-28, and the extension itself may change in breaking ways.